The gateway probe in the `claude-for-msft-365-install` setup wizard is a 1-token request (`"max_tokens":1`) sent to the organization's LLM gateway before the Claude Office add-in is deployed. Its HTTP status tells the admin what is happening. A 200 means the model works. A 404 means the gateway doesn't route that model name. A 429 means authentication works but there is no quota on that model. A 401 or 403 means the token is wrong.